**Self-test: getting content out of a response in the Anthropic C# SDK**

Each exercise starts from an `AnthropicClient` named `client` and a `parameters` object of the `Params` class that suits the call. `WithRawResponse` is the prefix that makes a call return its raw HTTP response.

**Exercise 1.** Fill the blank so that `deserialized` holds a typed message.

```csharp
var response = await client.WithRawResponse.Messages.Create(parameters);
Message deserialized = await response.____();
```

**Exercise 2.** Fill the blank so that the loop prints each streamed item.

```csharp
var response = await client.WithRawResponse.Messages.CreateStreaming(parameters);
await foreach (var item in response.____())
{
    Console.WriteLine(item);
}
```

**Exercise 3.** Fill both blanks so that the downloaded file is written to `path`.

```csharp
using var response = await client.Files.Download(parameters);
using var contentStream = await response.____();
using var fileStream = File.Open(path, FileMode.Create);
await contentStream.____(fileStream);
```

**Exercise 4.** True or false: the SDK can be used only with documented parts of the Claude API.

**Answers**

1. `Deserialize`. A non-streaming raw response can be turned into an instance of a C# class afterward, so `await response.Deserialize()` yields the `Message`.
2. `Enumerate`. For a streaming raw response, `response.Enumerate()` deserializes to an `IAsyncEnumerable`.
3. `ReadAsStream`, then `CopyToAsync`. The download is a binary response, so its content is read with `await response.ReadAsStream()` and copied with `await contentStream.CopyToAsync(fileStream)`. A file is one possible target, and any other `Stream` works too.
4. False. The typing is aimed at convenient use of the documented API, and undocumented or not yet supported parts of the API can be worked with as well.